**A colleague told me to flip "Scan user-created skills" in the Claude Desktop configuration window, but I can't find it.**

That is the older name, used before Claude Desktop 20.10192.0. In version 20.10192.0 or later of Claude Desktop on third-party (3P), the switch is called **Skill and plugin security scanning**. Open the in-app configuration window, find the switch under **Capabilities**, turn it on, and click **Apply Changes**. This enables skill scanning, the check for malicious skills and uploaded plugins. A change made in the in-app configuration window takes effect only after the app relaunches, unlike changes made through the Enterprise Admin Console, MDM, or a bootstrap server, which apply at the next configuration check.